Logs from an auction house's lot-description extractor showed a value nobody on the team recognized. Once in a long while, after the move from Claude Opus 5.5 to Claude Opus 5.6, a response ended with `schema_enforcement_failed`, and the handler had no branch for it.

This is a new stop reason, the label that explains why a response ended. Claude Opus 5.6 can return it in the rare case that a response fails to match the schema, under either structured outputs or strict tool use. On Amazon Bedrock the same situation produces an error instead.

Older handlers miss it because Claude Opus 5.5, Opus 5, Opus 4.8, 4.7, 4.6, 4.5, 4.1, Claude Sonnet 5.5 and Sonnet 5 don't return it. The auction house should move to the latest version of its SDK and update its response-reading code to discard such a response and retry a limited number of times.